A year of meter readings is a lot of text. An energy-audit assistant on Sonnet 5.5 sends all of it to the model, then shortens that tool output ten turns later when the conversation gets heavy. From that turn on, the model's earlier reasoning is gone.

Sonnet 5.5 has preserved thinking: the Claude API ties every `thinking` block to the messages before it, so shortening an old result on the client is an edit that invalidates the blocks after it. Sizing happens before sending and never after. The app truncates tool results, downscales images and counts tokens for documents at ingestion, ahead of the first request that carries them, and then leaves them untouched.

If the audit still outgrows its room, the reduction happens on the server. Context editing (tool-result clearing, thinking clearing) and server-side compaction do not count as edits.